`/ai-governance-legal:vendor-ai-review` is the command for reviewing a vendor AI agreement in the AI Governance plugin (`ai-governance-legal`), part of Anthropic's claude-for-legal repository. It takes the vendor or the file as its argument, as in the README's example:

```
/ai-governance-legal:vendor-ai-review openai-terms.pdf
```

The command returns three things: a term-by-term comparison of the agreement against the team's own positions, proposed redlines, and gaps to escalate. Like every output of the plugin, the review is a draft for attorney review and not a legal conclusion.